A wealth manager's client holds five private funds and dislikes surprise requests for cash. Before their review, the manager wants to know which fund is most likely to ask for money next.

The `/alts-brief` skill, from Anthropic's Claude for Financial Advisors plugin, gathers cash-flow detail for each alternative investment position: contributions, distributions, subscriptions, redemptions and the remaining unfunded commitment. It then tells Claude to note which fund holds the largest share of the remaining unfunded commitment. The skill's reasoning is that this fund is the one most likely to generate the next capital call, the request from a fund for part of the committed money. The manager therefore sees each position's flows and also the fund named as carrying the biggest unfunded share. The figures come from platform reads (iCapital, Addepar or CAIS), fund documents or the advisor.